**Collecting everything attached to one Zoom meeting**

A Zoom meeting's AI summary or recap-linked content, recording references, linked documents, and whiteboard links can arrive together in one meeting-linked asset bundle. Code that reads this bundle should not fix exact field names in advance; the Zoom plugin's zoom-mcp skill says to check a current live response before doing so. The Zoom MCP server tool that returns the bundle is `get_meeting_assets`, called with the meeting's ID or UUID:

```text
get_meeting_assets
  meetingId: "MEETING_ID_OR_UUID"
```